`strictKnownMarketplaces` and `blockedMarketplaces`, when placed in an SSH host's Claude Code managed settings, don't stop the hooks of a plugin that Claude Desktop copied from the user's device for a remote session. To stop those hooks, set `disableSideloadFlags` to `true` in the host's managed settings, which makes sessions there load no plugin from the device.